# Scheduling a nightly Claude Tag sync in Python

Suppose a team wants a job that runs each night, attaches a Claude Tag Bundle to channels, and rewrites that Bundle's instructions. It uses the Python SDK and the Claude Tag API, which manages Claude Tag in Slack and is in beta for Claude Enterprise organizations.

The job begins by reading the channels, passing Slack's own workspace ID:

```python
client = anthropic.Anthropic()

channels = client.beta.organization.claude_tag.slack_channels.list(
    slack_workspace_id="T01ABCD2EFG"
)

# Automatically fetches more pages as needed.
for channel in channels:
    print(f"{channel.id}: {channel.slack.channel_id}")
```

No paging code is required. The SDK's iterator asks for additional pages on its own, as the `ant` CLI does, so the `limit` page size puts no ceiling on how many channels the loop sees. A version built on cURL or the CLI's `--format raw` would have to request every page itself.

Attaching the Bundle night after night is harmless. Apart from creating a Bundle, every change can be repeated, and the resource stays as the first request left it. A second attach returns `200` and the existing Bundle target, the resource whose ID starts with `btgt_`.

Rewriting the instructions deserves more thought. If someone else edits them between the job's read and its write, the job's version replaces that edit. The last write wins, and no request accepts a precondition that could prevent it. If the other edit lands while the job's request is still running, the request can return a `409` conflict error. Both outcomes also apply when two callers change the same Claude Tag setting.